**Q: On Claude Ultra. Do I still have to buy credits before using the Claude API?**

No, buying isn't your only way in. Claude Ultra is one of three plans that include monthly API credits, alongside Claude Max and Claude Team. If you have any of them, claim the credits that your plan provides each month and use those to get started with the Claude API. These credits come from the plan itself: a new API account includes no free credits of its own, and the API has no free tier. Buying remains the other self-service route, on the Claude Console's Billing page at `platform.claude.com/spending/billing`, with a $5 USD minimum purchase.